**`Stream` checks, `parse(stream=)` and `compaction_control` on 1.x**

`Stream`, when used in an `isinstance` check, is one of several streaming and compaction items that break in the `anthropic` Python SDK 1.x; such checks need retargeting. `parse(stream=)` is replaced by `messages.stream()`. `compaction_control` is replaced by server-side compaction. A Claude API project upgrading from 0.x should search for all three.

```text
parse(stream=)          -> messages.stream()
compaction_control      -> server-side compaction
isinstance(x, Stream)   -> retarget the check
```